**What to gather before connecting Claude Code to a Google Cloud project**

An ID that starts with `wrkspc_` is a workspace ID, and together with the Google Cloud project ID it is one of two identifiers to have ready. The project itself must have finished account setup, and the installed Claude Code must be v2.1.307 or newer. Whether to install the gcloud CLI depends on the sign-in method: a Google account needs it, while a service account key file doesn't. These items are prerequisites for running Claude Code on Claude Models on Google Cloud (Anthropic managed).